**Copied the `Fallbacks` line from our refusal handler onto a beta messages request, and now the build fails. Same property name, so what gives?**

The two `Fallbacks` properties in the Anthropic C# SDK take the list of refusal fallback models in different shapes. On `BetaRefusalFallbackHandler`, the collection expression is written directly:

```csharp
new BetaRefusalFallbackHandler { Fallbacks = [new("claude-opus-4-8")] }
```

On the beta messages request, a bare `[...]` doesn't compile. Wrap it in `new(...)`:

```csharp
Fallbacks = new([new("claude-opus-4-8")]),
Betas = ["server-side-fallback-2026-07-01"],
```

The request version is the server-side array form. It needs the beta shown and is documented only for the Claude API and Claude Models on Google Cloud (Anthropic managed), while the handler is meant for other platforms.